Phase 6, Avoiding Metric Mismatch, belongs to the Optimization Function Selection reference in the scientific-problem-selection skill of Anthropic's bio-research plugin. It names four common gaps between a project and the way reviewers judge it. Basic science may be evaluated with technology metrics, and technology may be evaluated with basic science metrics. Within-category confusion arises when reviewers think a project must score on both of a framework's axes rather than either one. Time horizon mismatch arises when reviewers want immediate impact from long-term fundamental research.